If a Claude Files API response includes the expiry value only for files that were given an expiry, check which headers the request carried. That behavior belongs to requests sending the older beta header, `files-api-2025-04-14`. For setting an expiry with `expiresInSeconds` and reading it with `expiresAt()` in Java, the pattern to follow is `client.files()` without a beta header, in Anthropic Java SDK 2.56.0 or later.